A mobile developer named Aiko has picked her organization and project and wants the exact commands, in order, to get a first error report. For the Sentry triage quickstart in `anthropics/claude-quickstarts`, a scheduled Claude Managed Agents deployment, the flow has four steps:

```
uv sync
./agents/setup.sh --org <slug> --project <slug>
uv run python deploy.py
uv run python run_now.py
```

The `<slug>` values identify her Sentry organization and project. During `./agents/setup.sh`, Aiko approves access in the browser, and the quickstart's `CLAUDE.md` tells Claude to stop while she does so. On Sentry's screen, only **Inspect Issues & Events** and **Seer** stay checked, so she clears anything else before approving. After the approval, `deploy.py` and then `run_now.py` complete the flow.